Sourcegraph's connector for Claude enables four kinds of work, according to its Claude marketplace listing: semantic code search, symbol lookup, file retrieval and repository navigation. The listing says that these apply across an entire codebase, and it names private setups and multi-repo setups (code spread over several repositories) as included. The connector provides this by connecting Claude to Sourcegraph's code intelligence APIs.